**Who do I ask about our BAA or the HIPAA Implementation Guide for Claude? We're not sure we even have a rep.**

Start with your Anthropic account team. They handle questions about your Business Associate Agreement (BAA), the Implementation Guide for HIPAA Entities, and the unified HIPAA configuration, which is an organization setting on Claude Enterprise plans. If your organization has no account team, contact the support team instead.

Never include protected health information (PHI) in a support request. Describe the problem without patient details, and check anything you paste in before you send it.